**Q: I assumed the test servers used to grade MCP SDKs live in some central test repo and are useless to ordinary developers. True?**

That was not the plan. SEP-1730, the Model Context Protocol (MCP) proposal on SDK tiers created on 2025-10-29, intended each SDK's Everything server to be checked into that SDK's own repository. The Everything server is the example server, implemented by the SDK's maintainers from a spec, that the Conformance Test Client runs against.

Keeping it in the SDK's repository gives it a second purpose, since it also serves as an example for server implementers who build with that SDK. SEP-1730 has reached Final status and is preserved as a historical record of the design as accepted.